What a worker can negotiate alone differs from what results when that worker is linked to a collective voice, and the difference shows up both for the person and for the whole workforce. This view was offered to Anthropic in reply to a question about helping workers beyond negotiation, during a conversation about the AI support tool Ask Aya, built on Claude. It belongs to Ai-jen Poo, who co-founded the National Domestic Workers Alliance and serves as its President.